Taking one workspace off the workspace list of a telemetry destination is done with an HTTP `DELETE` request in the Claude API. The request names the destination first and the workspace second, and it affects only that one list entry:

```
DELETE /v1/organizations/telemetry_destinations/{destination_id}/workspaces/{workspace_id}
```

This operation belongs to the beta organization endpoints and is called Remove a Telemetry Destination Workspace.